**`compaction` and batches: two ways an async request fails**

The `compaction` parameter, which asks the Claude Messages API for compaction on demand, produces a 400 error when `messages` contains a running result or a late result from an async tool. A running result is sent while a call is in progress, and a late result arrives afterward. The error persists after every call has ended. Batch processing fails differently: a batched request that includes the wait tool or `status` ends with an `errored` result.